**Q: Our Anthropic org has Legacy ZDR. Once I accept the Platform Zero Data Retention terms, the Covered Models only turn on in my "Eligible customers" workspace, right? So the default workspace is fine for everyone else?**

It doesn't work that way. In an organization with Legacy ZDR (zero data retention), new workspaces in the Claude Console follow that setting. After you accept the terms, you can use the Covered Models named in them in all of your ZDR workspaces, and that includes the default one. Because of this, don't send Covered Model requests for customers who aren't eligible for ZDR until their workspace has 30-day retention. Turn it on for your "All other customers" workspace first, then route those customers' requests there.